For a saturating campaign, meaning one whose cost per lead rises along with spend, the ad-manager skill's gotchas file in Anthropic's Small Business plugin offers a "good" example in place of doubling the budget. With sample figures, it says to raise spend 20% at most, to USD 2,200 a month, and watch cost per lead for two weeks. If it holds under USD 60, raise again. If it crosses USD 65, "the audience is done and new creative beats new budget."